`compaction` blocks serve as substitutes for conversation history in on-demand compaction, a Claude API beta (header `compact-2026-09-04`) that summarizes a conversation on request. After receiving the block, the application makes three edits to its `messages` array. It deletes the messages that were summarized, it puts the block first, and it adds the next turn behind the block. Claude then receives the summary at the spot the earlier messages occupied. The block must be resent unchanged, and the beta header goes on each request that carries it.